**The git status snapshot and compaction in Claude Code**

The git status snapshot in Claude Code is refreshed after compaction, the process that summarizes conversation history so it fits the context window. Claude Code reads a new snapshot from the user's repository at that point. This happens on one condition: the session must have started with a git status snapshot.